A user who is asked for input in the middle of an MCP (Model Context Protocol) operation may take any amount of time to answer. If a server sends an elicitation request during a `tools/call`, for instance, the tool call stays open until that person replies. An HTTP request timeout or any other transport timeout MUST be able to accommodate this human-in-the-loop wait, which may have no upper limit. The obligation falls on implementers and comes from SEP-2260, created on 2026-02-16.